Now and then, a pest-control advice app gets a declined request, sometimes in the middle of a streamed reply. The developer's workaround searches the response text for apologetic phrases and blindly resends the question.

Claude Models on Google Cloud (Anthropic managed) treats refusals as features to build against. It supports classifier refusals and streaming refusals, neither with a beta label, and the second is the one to study for the streamed case. In place of the blind resend, three options sit under classifier refusals: server-side fallback, client-side fallback and fallback credit. All three are in beta.

The offering's other safeguard features are in beta too: Enterprise Frontier Safeguards, Enterprise Frontier Safeguards for customer traffic, and the Safety Cases API. Before choosing a fallback option, the developer should check the **Availability** section of its page to see which models support it.